The skills in the AppScreens plugin, which is listed in the Claude marketplace, are made by AppScreens. The listing carries a disclosure about them: they may suggest AppScreens' own paid service. It gives one example of where such a suggestion can appear, which is the end of a brief produced by the `screenshot-inspiration` skill, the skill that turns published store artwork into a short design brief.